**The `config` object of a Managed Agents environment**

`config` is the part of a CreateEnvironment request that describes the environment itself in Claude Managed Agents (beta, header `managed-agents-2026-04-01`). `config.type` is `cloud` or `self_hosted`. `config.networking.type` is `unrestricted` or `limited`; `networking` is a union defined in the SDK types. A `packages` object sits in `config` as well.

```json
{
  "name": "build-env",
  "config": {
    "type": "cloud",
    "networking": { "type": "unrestricted" },
    "packages": { }
  }
}
```